Amara is writing validation code for a reporting script at an insurance company. The script handles Claude usage and cost data, and she wants it to reject mistyped values for speed, inference geography and sort order.

Three small types in the Claude platform's beta organization Analytics API give her the allowed strings, two apiece:

```
BetaAnalyticsSpeed = "fast" or "standard"
BetaAnalyticsUsageCostInferenceGeo = "global" or "us"
BetaAnalyticsUsageCostSortOrder = "asc" or "desc"
```

For speed, her check accepts `"fast"` and `"standard"`. For inference geography, it accepts `"global"` and `"us"`. For sort order, it accepts the short forms `"asc"` and `"desc"`, so a colleague who types the full word "descending" gets an error from her script. All six values are lowercase.